**Q: So in the `anthropic_beta_agents` schema, the difference between "inline" and "predefined" agents comes down to whether they're saved. Have I got that right?**

That's correct. The Anthropic Terraform provider's `anthropic_beta_agents` data source distinguishes two kinds of agents in its `multiagent_20261001` settings. Inline agents are not saved. Predefined agents are saved agents, and each is resolved to a specific version. The pair shows up in two places under `items.multiagent.multiagent_20261001`. In `subagents.enabled`, `inline_agents` says whether the agent can define inline agents when it spawns session threads, and `predefined_agents` lists the saved agents it can spawn. In `workflows.enabled`, the same two names describe whether a workflow run's plan can define inline agents and which saved agents that plan can use.